Every night, a script that Hana wrote for a market research team removes the day's survey uploads from the Claude API. One morning the log shows HTTP status 400, and her error handler printed only "request failed". She wants the handler to tell the known causes apart.

The Claude API's Delete File endpoint, `DELETE /v1/files/{file_id}`, has four specific error codes, and all four arrive with HTTP status 400:

- `claude_code_key_creator_not_member`
- `cmek_key_disabled`
- `cmek_key_network_blocked`
- `organization_on_hold`

Since they share one status, the status alone cannot separate them, and Hana reads the code from `error.details.error_code` in the response body. She also keeps a fallback branch, because Delete File, like any Claude API method, can return the general HTTP errors in addition to these four.